**On `claude-opus-5-6`, I tacked a user's "how's it going?" onto the results for `grep` and `edit_file` while a test run was pending. No reply came. What happened?**

The timing worked against you. With async tools on Claude's Messages API, Anthropic recommends text that asks Claude to reply to the user, and that text goes in the answer to a `wait` call, the call Claude makes to wait for a running tool. Your response from `claude-opus-5-6` called other tools, so there was no wait answer to hold that text. In that situation, Claude's reply often doesn't reach the application.

If the user's message can wait, keep it until Claude calls only `wait` or ends its turn, and send it then. Forwarding it earlier means accepting that you may get no reply.